**`MAX_TOOL_TURNS` when the cap is hit**

`MAX_TOOL_TURNS`, set to 10, limits how many rounds of tool execution `processQuery` performs in the example Kotlin Model Context Protocol (MCP) client, which uses protocol version 2025-11-25. On reaching the cap, the function keeps the last response's text in its output list `finalText` and runs no further tools. If Claude requested more tools in that response, it appends `[Stopped after $MAX_TOOL_TURNS tool-use turns]`.

```kotlin
var wantsTools = false
response.content().forEach { block ->
    when {
        block.isText() -> finalText.add(block.text().get().text())
        block.isToolUse() -> wantsTools = true
    }
}
if (wantsTools) finalText.add("[Stopped after $MAX_TOOL_TURNS tool-use turns]")
```